**Q: My team tracks all its work in Linear, and our codebase is full of TODO comments we never get around to filing. Is there an MCP server for that?**

There is: Linear MCP. The claude-automation-recommender skill, part of the Claude Code Setup plugin in the GitHub repository anthropics/claude-plugins-official, recommends this Model Context Protocol server for teams that use Linear for issue tracking. One of its listed use cases is issue creation from code, with auto-creating issues for TODOs as the example.

The skill treats issue references like `ABC-123` as the sign of a Linear workspace. It also recommends Linear MCP for sprint planning, giving backlog management as the example.